A self-hosted sandbox in Claude Managed Agents (beta) affects both monitoring and retention. For monitoring, an `agent.tool_use` event can be waiting for your sandbox to return the tool's result. For retention, copies of tool inputs and outputs sit on your own infrastructure, and those copies are yours to retain or delete.